A developer at a property management firm finds two long `sha256:` strings in the `.env` file of a Docker Compose deployment that links Claude to the maintenance ticket system. She wants to know which image each string stands for and whether the pair comes from one release.

The strings are image digests, and on Docker Compose they identify the release of an MCP tunnel in Claude Enterprise. Release 3.0.0 has these two images:

```text
Proxy image: tunnel-gateway v1.0.0
sha256:c146ff0fe686494319ef97252d598165e0ae04f75ab0be15b1639bb4db176593

Tunnel client image: tunnel-client v0.4.9
sha256:c2c8d7e0b49f5cd892d76e9912d87a7c543d929425637d7d2fa7a57d1444f94b
```

Both digests begin with `c`, so a glance can confuse them: the one starting `c146ff0f` is the proxy and the one starting `c2c8d7e0` is the client. When both full values match her `.env` file, the deployment is release 3.0.0.